**Pre-release checklist for a Go app built on the Claude API tool runner**

Go through these items before shipping a program that uses `BetaToolRunner`, the beta component of Anthropic's Go SDK that automates the loop of tool calls and tool results.

- [ ] **No async tools are registered with the runner.** It has no support for them. Async tools require a manual loop, and that loop must follow the async-tools pattern, not the standard manual tool loop.

- [ ] **Streaming paths use the streaming variant.** Create it with `NewToolRunnerStreaming()` and iterate over it with `AllStreaming()`.

- [ ] **Tool changes have their beta.** Any call to `AddTools(tool)` or `RemoveTools(tool)`, which change the tools during a run, needs `anthropic.AnthropicBetaInlineTools2026_09_15` in `Betas`.

- [ ] **Compaction has its beta.** Calling `CompactBeforeNextTurn(anthropic.BetaCompactionConfigUnionParam{})` swaps the conversation history for a summary, and it needs `anthropic.AnthropicBetaCompact2026_09_04` in `Betas`. This is a different constant from the one for tool changes.

- [ ] **Calls that need sign-off are gated.** Since the app already uses the runner, the approval check belongs in the tool's handler, the function that carries out the tool call.

- [ ] **MCP tools are converted by the SDK.** Search the code for hand-written translation of an MCP server's schemas or results and remove it. The SDK's `mcp` package turns the server's tools into runner tools; add it first with `go get github.com/anthropics/anthropic-sdk-go/v2/mcp`.

- [ ] **Remote MCP servers were considered separately.** If the server is remote and the API can reach it, look at the MCP Connector instead.